A multilingual team may want Claude to reply in whichever language a Slack question uses. Saving that instruction on one channel needs Slack's workspace ID and the channel ID from the channel's details, passed to the Python SDK's `slack_channels.create`:

```python
client = anthropic.Anthropic()

channel = client.beta.organization.claude_tag.slack_channels.create(
    slack={"workspace_id": "T01ABCD2EFG", "channel_id": "C05HJKL6MNP"},
    settings={"instructions": "Answer in the language of the question."},
)

print(channel.id)
```

This belongs to the Claude Tag API, a Claude Enterprise-only beta. For a previously set-up channel, stored instructions would be overwritten, while settings omitted from the request stay unchanged.